**Q: I've always quoted `request-id` when reporting a Claude API problem. Is that the one to search for in CloudTrail now that we're on Claude Platform on AWS?**

No, use `x-amzn-requestid` for that. Each response from Claude Platform on AWS carries two request IDs in its headers, and they serve different audiences:

| Header | Role | When to use it |
| --- | --- | --- |
| `x-amzn-requestid` | AWS request ID, the primary one, indexed in AWS CloudTrail | Investigating with AWS tooling or contacting AWS support |
| `request-id` | Anthropic request ID, the secondary one | Contacting Anthropic support |

Your habit still holds when you write to Anthropic support. For a CloudTrail lookup or an AWS support case, supply the AWS ID. Recording both from each response leaves you ready for either conversation.